Commentary written by a chess app's Claude-powered annotator is scored against a fixed test set, called an eval. Rounds six and seven of prompt tuning barely moved the score, and the maintainer is ready to declare the work finished.

Two flat rounds are too few to support that call. The `/claude-api hillclimb` workflow, which repeats a cycle of running the eval, reading failures and changing the app, has a stopping rule named "until plateau". It ends the loop once the chosen target has improved by less than a threshold, delta, for K consecutive rounds, and K must be at least 3. The annotator therefore gets an eighth round.

A second trigger belongs to the same rule. Every other recorded metric is a guardrail that must hold, so if latency regresses outside noise in round eight, the loop stops there and reports.